A security engineer maintains a vulnerability triage service for her company's internal software. She has heard of a Claude model aimed at defensive security work and is looking for a sign-up button so she can try it on her backlog of findings.

The model she has in mind is Claude Mythos Preview, which Anthropic announced on April 7, 2026 as part of Project Glasswing. It was made available as a gated research preview for defensive cybersecurity work, the kind of purpose her triage service has. Gated means that not every developer can reach it: access at that announcement was invitation-only. She should therefore not plan the service around Claude Mythos Preview unless her organization has been invited. Information about both the model and Project Glasswing is at `https://anthropic.com/glasswing`.